**ZDR eligibility and session deletion**

Zero data retention (ZDR) is not available for Claude Managed Agents (beta), with one exception: self-hosted Managed Agents under Legacy ZDR. Sessions are stateful resources, and their transcripts persist until you delete them. Two habits follow. Store the events you want to keep in your own logs, and delete each session once you no longer need it.